**Code review question: a colleague wrote a while loop over pages of message batches in Java, and I used `autoPager()`. Is one of us using the Anthropic SDK wrong?**

Neither of you is. The Anthropic Java SDK supports both ways of reading paginated results, meaning lists that the Claude API returns one page at a time. Your version, `autoPager()`, goes item by item across all pages and fetches more pages automatically as needed. Your colleague's version works page by page: `items()` gives the entries on the current page, `hasNextPage()` says whether another page exists, and `nextPage()` requests it.

Both start from the same call, where `client` is an `AnthropicClient`:

```java
BatchListPage page = client.messages().batches().list();
```

Choose `autoPager()` when only the items matter, and the manual methods when your code should control each page request.